While reviewing a pull request, a staff engineer at an education startup notices that two internal tools look up the same trace export target in different ways. One sends a version header and the other sends none, and she wants to know whether the second tool is wrong.

It is not. On the Claude API's Retrieve a Telemetry Destination endpoint (`GET /v1/organizations/telemetry_destinations/{destination_id}`), which reads an OpenTelemetry export destination's configuration, state and latest delivery results, `anthropic-version` is an optional string header. The reference examples for this endpoint do include it, with the value `2026-10-21`. To make both tools match those examples, she can ask for this form:

```bash
curl https://api.anthropic.com/v1/organizations/telemetry_destinations/$DESTINATION_ID \
    -H 'anthropic-version: 2026-10-21' \
    -H "Authorization: Bearer $ANTHROPIC_API_KEY"
```